**What happens to the cash-flow-snapshot confidence band when customers pay immediately?**

The normal formula breaks, so the skill skips it. In Anthropic's Small Business plugin, the cash-flow-snapshot skill's confidence band formula divides the standard deviation by the mean payment lag. With a mean lag of 0, as with immediate-payment customers like Square POS, that produces a divide-by-zero error or an infinite band. The skill's rule is that if the mean lag is ≤ 1 day, Claude sets `band_pct` to 5% and does not attempt the division. The 5% figure reflects low variance and near-immediate settlement, and the rule covers any mean lag up to one day, not only exactly zero.